**Which value identifies a workspace in the KMS policy?**

*Restricting a Claude CMEK key to a few workspaces. Do I list workspace names in the AWS policy?*

Use compartment IDs, not names. When you limit an AWS KMS customer-managed encryption key (CMEK) to specific Claude workspaces, the key policy condition identifies each allowed workspace by its compartment ID. That value appears in the Claude Console as **Compartment ID**, and the Get Workspace endpoint returns it as `compartment_id`. It goes into this part of the policy's `Condition` block:

```json
"StringEqualsIfExists": {
  "kms:EncryptionContext:anthropic:compartment_uuid": ["<COMPARTMENT_UUID>"]
}
```

Put the compartment ID of every workspace that uses the key into that array.